**Is there a way to check from inside Claude Code whether my account is enrolled in the Cyber Verification Program?**

Yes. Type `/access` at the start of a message in a Claude Code session. It opens a list of the verification programs that your account is in, and the Cyber Verification Program is one example of what can appear there. The list is read-only, so it shows your status without letting you change anything from that view.

Two conditions apply. You need a Claude subscription, and you need Claude Code v2.1.334 or later. If `/access` isn't working for you, check both before assuming that your account has no programs.